Someone who wants a single course that runs from making a first API request to studying agents, in the setting of Amazon Bedrock, can find one at academy.claude.com. Between those two ends, the syllabus teaches how to evaluate prompts, how to engineer them, how to give Claude tools, how to implement Retrieval Augmented Generation, which features Claude has, and how to work with the Model Context Protocol. Claude Academy lists it under the title "Claude with Amazon Bedrock".